**Where a Rust registry token is safe from sandboxed commands**

A startup's backend lead uses a private Rust registry. One operation that needs his registry token fails in the Windows sandbox, and he considers moving the token into cargo's general settings file to get past it.

In the Windows alpha of the Anthropic Sandbox Runtime, the profile read grant makes the cargo directory readable, but `credentials` and `credentials.toml` in it stay unreadable. They are denied on the files themselves, whatever names the directory, so pointing `CARGO_HOME` there does not expose them. Any operation that needs a registry token fails inside the sandbox for that reason.

Moving the token changes who can see it. Cargo's `config.toml` stays readable, like `.npmrc`, so a registry token written there rather than in `credentials.toml` is readable to sandboxed commands.